`agent`, `environment_id`, `vault_ids` and `resources` are the arguments that a GitHub task passes to `client.beta.sessions.create` in the Python SDK for Claude Managed Agents. `agent` receives the `agent.id` returned by `client.beta.agents.create`. `environment_id` names the environment, a reusable configuration template for the container. The last two are lists: `vault_ids` holds the vault with the GitHub MCP OAuth credential, and `resources` holds the repository.

```python
import os

session = client.beta.sessions.create(
    agent=agent.id,
    environment_id=env_id,
    vault_ids=[vault_id],
    resources=[{
        "type": "github_repository",
        "url": "https://github.com/owner/repo",
        "authorization_token": os.environ["GITHUB_TOKEN"],
        "checkout": {"type": "branch", "name": "main"},
    }],
)
```